**Q: I've maintained our Zoom Contact Center integration for a while, and its behavior shifted after a release. What steps does the Zoom plugin for Claude recommend?**

Its Contact Center troubleshooting guide, "Common Drift and Breaks", lays out three steps. First, confirm which SDK version is running in production. Second, review the changelog and the deprecation notes. Third, add adapter guards for optional fields and methods. The causes that the guide considers likely are a minimum version enforcement date being reached, a deprecated callback being removed or changed, and new SDK defaults in channel behavior. The Zoom plugin is partner-built and is kept in the GitHub repository anthropics/knowledge-work-plugins.